**Q: If my MCP client only lists one folder as a root, the server is sandboxed to that folder, right?**

That is a mistaken assumption. Roots in the Model Context Protocol (MCP) are the directories and files that a client reports as relevant to a server, and they serve as informational guidance. They are not an access-control mechanism, and the protocol does not enforce that a server stays within them. Servers SHOULD respect root boundaries and validate paths against the roots they receive, but listing a single folder does not technically confine a server to it. Clients that expose roots MUST implement proper access controls themselves.

Keep in mind as well that Roots is deprecated as of protocol version `2026-07-28`, and new implementations SHOULD NOT adopt it.